**Q: I'm writing `config/tunnel-client.yaml` by hand for a Claude Enterprise MCP tunnel on Docker Compose and I'm not sure what goes in it. Where does it find the token and the proxy?**

The tunnel client reads its connect token from the file named in `relay.token_file` and reaches the proxy at `proxy.url`. The reference file is:

```yaml
relay:
  tunnel_id: ${TUNNEL_ID}
  token_file: /etc/tunnel-client/connect-token
proxy:
  url: http://mcp-proxy:8080
  allow_non_loopback: true
drain_timeout: 60s
servers:
  - name: docs
  - name: search
```

Leave `${TUNNEL_ID}` exactly as written rather than substituting your tunnel ID. Under `servers`, list the names of your own routes, matching those under `routes` in `config/mcp-proxy.yaml`. Once both config files exist, set their permissions from the deployment directory:

```bash
chmod 644 config/*.yaml
```